**Safety briefing: before running the computer-use-best-practices agent**

The computer-use-best-practices quickstart in Anthropic's anthropics/claude-quickstarts repository takes little effort to start. A developer can open its folder in Claude Code and run `/first-run` for a guided walkthrough, or enter three commands:

```bash
python -m pip install -r requirements.txt && python -m playwright install chromium
echo "ANTHROPIC_API_KEY=<YOUR API KEY HERE>" > .env
python -m computer_use "open TextEdit and type hello world"
```

The last command moves the real mouse and keyboard, and the README asks people to read its caution block before running it.

**The risk.** The agent holds full control of the mouse, keyboard and screen. According to the README there are "no safeguards" against three kinds of harm: screenshots with sensitive information being uploaded to the API, important data being deleted or overwritten, and any application on the machine being opened and operated. Running it outside a virtual machine (VM) is therefore "strongly discouraged".

**The instruction.** The agent belongs inside a disposable macOS VM. UTM and Parallels both support macOS guests. The authors say that they use these tools internally for this purpose, and they add that they are not affiliated with either project or company and do not endorse them over alternatives.

**The alternative.** The quickstart is a teaching scaffold. For computer-use functionality that comes with built-in safeguards and user-in-the-loop controls, the README names Cowork, available at https://claude.ai/downloads.